**A roughly 300× cut in server load from slower polling**

Server load fell by about 300×, as Anthropic's changelog reports, when a connected session stopped polling every 1–2 seconds and began polling only once per 10 minutes. The slower interval applies while the connection is up. If the transport is lost, fast polling wakes immediately, so reconnecting was not affected. This was the change to the Remote Control `/poll` rate that shipped in Claude Code 2.1.70.